Trusting an allow from the session is unsafe when a script could have sent it. In Claude Managed Agents, a script with an API key, a Claude API access token or a self-hosted worker's cloud credentials can post a `user.tool_confirmation` for its own call. Keeping those credentials away from the script is the first defense. Where that is impossible, a Python client writes down what its user decided before sending the confirmation, then checks that record and executes a call marked `ask` only if the record says allow.